**Q: Kotlin MCP client cleanup. What has to be shut down, and in what order?**

The Kotlin client in the Model Context Protocol (MCP) "Build an MCP client" tutorial releases three things. Its `MCPClient` class implements `AutoCloseable` and overrides `close()` like this:

```kotlin
override fun close() {
    runBlocking {
        mcp.close()
    }
    serverProcess?.destroy()
    anthropic.close()
}
```

First it closes `mcp`, the MCP Kotlin SDK `Client`, with the call placed inside `runBlocking`. Next it calls `destroy()` on `serverProcess`, which stops the MCP server process that the client launched. That property is declared as `private var serverProcess: Process? = null`, so the `?.` safe call skips this step when no server was started. Last comes `anthropic.close()`, which closes the Anthropic Java SDK client used to call Claude.